Daniel wrote a small add-on that shows a panel in Claude Code. On his large office monitor the panel runs down the right side of the conversation. On the train, in a narrower window on his laptop, the same panel shows up as a framed box just above where he types, and he suspects he broke something.

Nothing is broken. What Daniel built is a pane, drawn by a Claude Code mod, and Claude Code places a pane according to the terminal. In a wide fullscreen terminal, the pane is a sidebar beside the transcript. In any other case, a narrower terminal included, it is a framed region above the prompt. Both placements are the same pane, opened with a call such as `$.ui.open({ id: 'hello-tabs' })` and filled by the mod's `ui.render` hook. Daniel should plan his content so that it reads well in either position.